One kind of system entry in a Claude Messages API history may come after any turn, even a plain `assistant` reply, provided it is added after everything already sent. It has `role: "system"`, empty `content`, and only `output_config.effort` (beta). Pairing it with a neighboring system message that carries content removes that freedom, since back-to-back `system` messages are evaluated as a group. The group must then follow a `user` turn or an `assistant` turn ending in a server tool result, and must close `messages` or lead into an `assistant` turn. Such an entry is an effort-only message.